`test-hook.sh`, the plugin-dev toolkit's script for testing Claude Code hook scripts, has three options. `-v, --verbose` shows detailed execution information. `-t, --timeout N` sets the timeout in seconds, with a default of 60. `--create-sample <event-type>` generates sample test input for the given event type.

```bash
# Create sample test input
./test-hook.sh --create-sample PreToolUse > test-input.json

# Test with verbose output and custom timeout
./test-hook.sh -v -t 30 my-hook.sh test-input.json
```